**If my first query ends in an error, do I lose the IDs I was collecting to resume a subagent?**

IDs that your loop has captured stay available. A single-shot `query()` in the Claude Agent SDK yields the error result first and only afterward raises (Python) or throws (TypeScript). Wrap the loop in try/except or try/catch and declare the variables outside it. Any session ID and agent ID will have been captured before the exception. This Python example captures the session ID, with `options` standing for your `ClaudeAgentOptions`:

```python
session_id = None
try:
    async for message in query(
        prompt="Use the endpoint-finder agent to find all API endpoints in this codebase",
        options=options,
    ):
        if hasattr(message, "session_id"):
            session_id = message.session_id
except Exception as error:
    print(f"Session ended with an error: {error}")
```

Check that both IDs are set before you run the resuming query.